On Monday morning, a customer support manager at an online pet store finds that only some of the weekend's orders reached the warehouse system. The Celigo pipeline that moves them is live, and he wants to know the cause before anything about it is changed.

The Celigo plugin in the Claude marketplace has the `/celigo-troubleshoot` command for this situation. It diagnoses a failing, partial, empty, or stuck Celigo flow, a flow being a pipeline that moves data between systems. The command reads the flow's runs, errors, and execution logs, finds the root cause, and says what to fix. His missing orders are the partial case. The command is described as read-only until the user asks for the fix, so he can read the diagnosis first and request the fix afterward.